**What does "Human Review" refer to on Claude Platform, and can I enable it on an EFS workspace so Anthropic handles the flagged items?**

Human Review is short for Anthropic Human Review. When it is on, a small, specialized team at Anthropic is able to review the findings of automated safety monitoring, the automated systems that look for patterns of misuse across many requests.

You can't enable it on a workspace that uses Enterprise Frontier Safeguards (EFS, in beta). Under EFS, Anthropic Human Review is off at all times, and people at your own organization review the findings instead. The feature belongs to workspaces on Anthropic-managed storage, which by definition aren't on EFS.